**Workload Identity Federation for Claude Code in GitLab CI/CD**

Workload Identity Federation (WIF) lets a GitLab CI job impersonate a Google Cloud service account using the OpenID Connect token that GitLab mints for it. A Claude Code job on Google Cloud's Agent Platform therefore needs no stored service account keys. Two practices go with this setup in the beta Claude Code GitLab CI/CD integration: make the trust conditions specific to the repository, and use least-privilege service accounts.